**Q: We run the Anthropic Terraform provider with an Admin API key. I suspect that key type simply can't attach external storage to a workspace. Am I right?**

You are. An Admin API key can't set `inference_data_privacy`, the setting through which `anthropic_beta_workspace` attaches an `anthropic_beta_external_storage` bucket to a workspace. Use an API key that belongs to a user or to a service account, or use an OAuth token. The credential isn't the only requirement: `efs-2026-10-01` also has to be listed in `betas`, on the resource or in the provider block, or the API refuses the write with "'inference_data_privacy' is not a valid field."